A ferry operator's rebooking agent has a fallback list that includes two older models. Its developer expects every entry to reason after each timetable lookup under one request format, and plans to fix any gap by changing cloud provider.

The behavior in question is interleaved thinking, or thinking between tool calls, which is normally part of adaptive thinking. Two supported models get it differently:

* Claude Opus 4.5 (`claude-opus-4-5-20251101`)
* Claude Haiku 4.5 (`claude-haiku-4-5-20251001`)

They interleave only when extended thinking, which is deprecated, is combined with the beta whose header is `interleaved-thinking-2025-05-14`. Changing provider does not help, since the condition holds on every platform that offers the feature, from the Claude API to Amazon Bedrock and Microsoft Foundry. The developer can give these two entries their own request path, or replace them with supported models such as `claude-opus-5-6` and `claude-haiku-5-5`.